**A syntax error in settings.json keeps Claude Code from saving your model**

A syntax error in `~/.claude/settings.json` stops Claude Code from storing a new default model. Because it can't read the existing content back, Claude Code declines to overwrite the file and makes no change to it. The session in progress still moves to the model you selected, while the next one starts on the old default. Correct the file so it parses, and run the `/model` switch a second time. This case shows up as a "couldn't save it as your default" notice whose reason is `isn't valid JSON`.